**Q: Somebody changed a scheduled task last month and I'd love to know who and when. I've been searching the Activity Feed for an hour with no luck. Am I filtering wrong?**

Your filter isn't the problem. The Activity Feed in the Compliance API does not record a user editing a scheduled task, and it doesn't record a user creating or deleting one. There is no event to find.

Looking up the task itself won't fill the gap, because no Compliance API endpoint lists or retrieves scheduled tasks. For a Claude Enterprise organization, the available record is the runs: the remote session list returns cloud runs of Cowork scheduled tasks, as long as the user hasn't deleted the task, which deletes those sessions.